Fans who need to track an order, look up event information, get help accessing a ticket or settle a policy question can receive support at any hour and in any language. Anthropic's case study attributes this service to the AI virtual assistant that StubHub, the live event marketplace, runs on Claude. A growing share of StubHub's customer issues is handled by the assistant from start to finish.